# Upgrade checklist for platform teams: Claude Code 2.1.257

Work through these checks before rolling out the September 1, 2026 release of Claude Code, version 2.1.257.

1. **Search for network paths.** Look at `additionalDirectories` values, at scripts that pass `--add-dir`, and at instructions that tell people to run `/add-dir`. The release made all three reject UNC shares and `/net/<host>` automounts, with a message shown before the path is touched. On Windows, replace the share with a mapped drive letter.

2. **Inspect merged managed settings.** If you set `managedSourcesBehavior: "merge"`, find every source that defines `sandbox.ripgrep` or `sandbox.credentials.awsPairs`. Their values stopped being combined, and the highest managed source that sets a key supplies all of it.

3. **Expect model discovery traffic to your gateway.** Where `CLAUDE_CODE_ENABLE_GATEWAY_MODEL_DISCOVERY=1` is in place, setting `CLAUDE_CODE_DISABLE_NONESSENTIAL_TRAFFIC` ceased to prevent discovery, because your gateway is the only thing queried. Have the gateway supply a `description` for each model if you want the `/model` picker to show more than "From gateway".

4. **Decide on a subagent model policy.** The new `CLAUDE_CODE_SUBAGENT_MODEL_FORCE` variable puts every subagent on `CLAUDE_CODE_SUBAGENT_MODEL` (or the main model). Model overrides given at spawn time or in an agent definition are ignored under it, so warn the owners of those definitions first.

5. **Review runner git setup.** `claude self-hosted-runner --configure-git` started enabling git push negotiation. From a stale clone, a new branch's first push then sends just the new commits and not the entire tree.